A news publisher is moving the safety data for its Claude-based headline tool to a different Amazon S3 bucket. The draft runbook begins by disconnecting the old bucket.

That first step is the one to remove. With customer-owned storage in Enterprise Frontier Safeguards (EFS, in beta), detaching first can send new Sealed Safety Data to Anthropic-managed storage. Through the Admin API, register the new bucket, activate it, and then send the attach request with the new ID. If `transcripts_storage`, the field for Transcripts and Safety Cases, names the old bucket, change it in the same request. In Python, with `new_storage_id` holding the new bucket's ID:

```python
workspace = client.beta.organization.workspaces.update(
    "wrkspc_01JwQvzr7rXLA5AGx3HKfFUJ",
    inference_data_privacy={
        "safeguards_storage": {
            "type": "external",
            "external_storage_id": new_storage_id,
        },
        "transcripts_storage": {
            "type": "external",
            "external_storage_id": new_storage_id,
        },
        "human_review": {"type": "disabled"},
    },
    betas=["efs-2026-10-01"],
)
```